**Q: Someone told me the Kpler connector for Claude includes tools for screening and vessel risk. Is that true?**

It is true. The Kpler MCP connector, listed in the Claude marketplace, has two tools for compliance and risk: `kpler_get_compliance_screening` and `kpler_get_vessel_risks`. Compliance risk is one of the areas of Kpler's maritime and commodities intelligence that the listing says the connector covers, and compliance officers are one of the four groups of day-to-day Kpler users it is built for, alongside analysts, traders and operators. Both tools are read-only and cannot modify data in Kpler's systems.